Code execution on the Claude API is an Anthropic-hosted container with file and bash sub-tools already built in. It is server-side, so nothing executes on the client. The tool suits a developer who wants Claude to run code but does not want to manage the sandbox (the isolated environment the code runs in).